**Uncolored code and raw diffs from a mod in VS Code**

A snippet with no colors and no line numbers, or a diff that appears as raw text, is expected when the VS Code extension draws a Claude Code mod's output. (Mods are plugins whose `ui.render` hooks return trees of elements.) The extension renders the `Code` element as though `language`, `path`, `startLine`, `format`, and `wrap` were missing. The raw diff comes from dropping `format`, which makes the following setting ineffective in that app:

```js
format: 'diff'
```